**Earlier setup template: the four update steps**

An earlier setup template, reported by **Test setup** or the Admin API's activate request, means that your Google Cloud customer-owned storage bucket in Enterprise Frontier Safeguards (beta) needs the current Terraform file.

1. Add any new Anthropic accounts wherever you listed them.
2. Click **Finish setup** in the Claude Console, enter your project's ID, and download the file over the old one.
3. Run `terraform init`, then your apply command with the same values. If the plan fails or would destroy or replace anything, answer `no` and contact your Anthropic account team.
4. Wait 10 minutes, then test or activate again.